**Which early stops does the "Finishing work" prompt fix on Claude Fable 5.2, and which survive it?**

The prompt is Anthropic's suggested persistence text for the system prompt, starting with:

```text
# Finishing work
Please avoid stopping while you still owe work the user asked for.
```

Anthropic replayed recorded sessions from an agentic coding product at `medium` effort with a version of it. Most endings where Claude Fable 5.2 asked permission or offered to continue went away. Endings where the model listed the remaining work and then stopped were not removed. Overall, about half as many sessions finished with work that could have been continued, and output tokens rose by about 30 percent.